# Questions members ask about their spend in Claude Enterprise

These answers are for people on usage-based Enterprise seats who check Settings > Usage in Claude on the web or Claude Desktop.

**How close am I to my limit?**
The page gives your spend this month, any monthly spend limit set for you, and when it resets.

**Is that number what my company pays?**
Not necessarily. Both spend this month and daily spend reflect usage as it counts toward your spend limit. They aren't billed amounts, and the organization's invoice can show something different.

**Which of my skills cost the most?**
"Spend by skill" ranks your skills by estimated spend, covering the current month through yesterday. Its costs are estimates rather than billed charges. This section, like daily spend by product, appears only when the organization is on usage-based billing.

**Can I tell which products and models I rely on?**
Yes, the page shows your share of this month's requests by product and by model. These shares, "Spend by skill", and daily spend all depend on Member analytics, an organization-wide setting. It has been on by default since July 11, 2026, and the breakdowns disappear if your organization turns it off.

**Will checking my usage change anything?**
Your limits, plan, and billing stay the same.

**Who else can see my usage?**
Your organization's admins may see it in analytics and spend reports.

**I left Claude signed in on another computer.**
The page lists the devices signed in to your account, and you can sign out of other browsers and apps there.